On a ski-resort concierge kiosk, the screen is meant to show which town Claude is checking while it composes the request. Instead the arguments appear in one lump at the end.

Without eager input streaming, the Claude API buffers each tool-input parameter. Turning it on streams the input as it is generated. In the TypeScript SDK, a tool for the beta tool runner (the helper that executes Claude's tool calls) can be defined with `betaZodTool`, which takes a name, a description, a Zod `inputSchema` and a `run` function.

```typescript
import { betaZodTool } from "@anthropic-ai/sdk/helpers/beta/zod";
import { z } from "zod";

const getWeather = betaZodTool({
  name: "get_weather",
  description: "Get current weather for a location",
  inputSchema: z.object({
    location: z.string().describe("City and state, e.g., San Francisco, CA"),
  }),
  run: async ({ location }) => `72°F and sunny in ${location}`,
  eager_input_streaming: true,
});
```

Passing the flag as an option works on `@anthropic-ai/sdk` 0.136.0 and later. Earlier releases spread it onto the result: `{ ...betaZodTool({...}), eager_input_streaming: true }`.